**Opus 5.5 vs. Sonnet 5.5 for a research agent: worth the extra money?**

On Anthropic's DeepResearch Bench II runs, a rubric-graded research benchmark run through the Messages API, the extra spend bought a small but measurable improvement. Over the 44 tasks that all settings answered and the judge fully graded:

| Model | Effort | Score | Cost per task |
| --- | --- | --- | --- |
| Claude Sonnet 5.5 | `high` | 57.2% | $1.13 |
| Claude Opus 5.5 | `medium` | 59.6% | $1.68 |

Claude Opus 5.5 therefore led by 2.4 points for roughly 1.5 times the price. The 95% interval on that difference runs from 1.0 to 3.8 points, so it excludes zero. Keep in mind that the 44 tasks omit any on which an attempt was stopped, and the dollar amounts count model tokens at list prices only.